**Q: Some turns in my chat are streamed to a UI and others run in the background with a smaller token cap. Does that mix break a message thread?**

It works fine. On a Messages API message thread (beta), `stream` and `max_tokens` may differ from one turn to the next, and so may `stop_sequences`, `metadata` and `service_tier`. The general rule is that a field can vary unless it is create-only (`system`, `tools`) or fixed. The fixed ones are `model`, `tool_choice`, `thinking`, `mcp_servers` (tokens excepted), `context_management`, `output_config`, the `skills` in `container`, top-level `cache_control` and the set of `anthropic-beta` values.

One field is outside that rule: `fallbacks` is a special edge case, so don't assume it varies as freely as `max_tokens` does.